Load tests for an escape-room booking assistant hit the same Claude Haiku 5.5 deployment that real customers use. The developer wants the two kinds of traffic managed apart without changing models.

Microsoft Foundry allows custom deployments for this. A deployment is the model instance that API calls reach. Its name defaults to the model ID, here `claude-haiku-5-5`, but the Foundry portal lets you create more deployments under other names to manage different configurations, versions, or rate limits. A name cannot be changed after creation.

Requests must carry the deployment name, which is not necessarily the model ID. In Python:

```python
import os
from anthropic import AnthropicFoundry

client = AnthropicFoundry(
    api_key=os.environ.get("ANTHROPIC_FOUNDRY_API_KEY"),
    resource="example-resource",
)

message = client.messages.create(
    model="booking-loadtest",  # custom deployment name
    max_tokens=1024,
    messages=[{"role": "user", "content": "Hello!"}],
)
```